**Q: For the subagents we keep, my understanding is that the main agent should usually call them like tools instead of handing over the chat. Correct?**

Yes. Anthropic's October 2026 article on folding subagents says that calling a kept subagent as a tool lets the main agent continue holding the conversation. It recommends a full handoff, where the subagent takes over the conversation, only when the subagent needs to talk to the user directly. The tool approach lets you define a shared response schema for subagents, have the main agent verify conclusions against real data, and trim the input to any final synthesis step. Anthropic calls it a good first step: the subagents need no rewrite, and you get a baseline on the task-completion eval before deciding to fold any in.